**Two ways a domain restriction shows up at runtime**

Imagine an agent in Claude Managed Agents (beta header `managed-agents-2026-04-01`) whose two web tools each list only `arxiv.org` in `allowed_domains`. When it searches, matches from other sites are left out of what `web_search` returns. When it tries to open a page on another site, `web_fetch` hands back an error result instead of page content. A developer watching the session sees that failure as an `agent.tool_result` event flagged `is_error: true`, and the error code named in its content is `url_not_allowed`.